**The server won't come up on the new version**

If self-hosted Claude Managed Agents refuses to start once you move off 0.17.0 or earlier, inspect your sign-in and key settings. A real identity provider must be on HTTPS, so look for `http://` in `issuer_url`; only the quickstart's mock sign-in provider may keep it. The publicly known placeholder `<pick-a-strong-server-api-key>` is not accepted as the server API key. With a provider that other organizations also use, some unsafe `roles` entries block startup too, though others pass unnoticed and need your own review.